**Which scope name matches which Claude Code file**

Someone editing `~/.claude/settings.json` is working in Claude Code's `User` scope. The file `.claude/settings.json` is the `Project` scope, and `.claude/settings.local.json` is the `Local` scope. Settings that the organization deploys are called `Managed`. When a key is allowed in every one of these four locations, its scope label is `Any file`. The separate file `~/.claude.json` holds a small set of keys whose scope label is `Global config`.